# Parsing Safety Case files so that format growth doesn't break you

Anthropic delivers each Safety Case in Enterprise Frontier Safeguards (beta) as `review-cases/<id>.json` in your Case bucket (the path shown is for Amazon S3). The file asks your team to investigate messages. Its top-level fields are `schema_version`, `id`, `status`, `created_at`, `updated_at`, `workspace_id`, `policy_categories`, `enforcement_action`, `transcripts` and `derived_data_object_keys`.

Three parts of the format are open-ended. A version later than `schema_version` 1 can add fields, and Anthropic can add values to both `policy_categories` and `status.reason.type`. Other parts can be null or missing. This Python function allows for each case:

```python
import json

QUEUES = {"cyber": "cyber-queue", "bio": "bio-queue"}

def summarize(raw):
    case = json.loads(raw)
    reason = case["status"].get("reason")
    return {
        "id": case["id"],
        "workspace": case["workspace_id"],
        "closed_because": reason["type"] if reason else None,
        "queues": {QUEUES.get(c, "default") for c in case["policy_categories"]},
        "messages": [
            (t["item_id"], t.get("user_profile_id"), t["object_key"])
            for t in case["transcripts"]
        ],
    }
```

- `status.reason` exists only when `status.type` is `closed`, and even then it is `null` if Anthropic gave no reason. The known types are `responded`, `window_ended` and `ended_by_anthropic`.
- An unfamiliar risk category falls to the default queue.
- `user_profile_id` is read with `.get`, since Anthropic can drop the key even when you sent a user profile.
- `object_key` is `null` when Anthropic kept no copy, and a non-null key can point to an absent object.
- `workspace_id` is a `wrkspc_` ID or `null`. Don't build Transcript paths from it, because the folder in `object_key` is the workspace's UUID, or `default` when no workspace is named.

Key your records on `id`. The `rvc_` value also names your response file and is the ID used by the Safety Cases API.